Two changes arrive together in one step. Organization Admins gain the ability to turn off Anthropic Human Review, and the Compliance API begins recording activity, both in your organization and in other eligible organizations tied to your Verification Portal profile (later-linked ones can get it too). The Compliance API change isn't limited to the workspaces you planned. The step is accepting the terms for Enterprise Frontier Safeguards, in beta on Claude Models on Google Cloud (Anthropic managed).